# Design note: rolling out security-guidance to a team that uses Claude Code

**Goal.** Every developer working in our repository should have Claude check its own changes for vulnerabilities through the security-guidance plugin.

**Option A: project settings.** Commit this as `.claude/settings.json`:

```json
{
  "enabledPlugins": {
    "security-guidance@claude-plugins-official": true
  }
}
```

The declaration turns the plugin on for local sessions that teammates start in the repository. The file alone does not finish the job. Each person also has to run the command below, one time for every clone they keep:

```bash
claude plugin install security-guidance@claude-plugins-official --scope project
```

A developer with two clones therefore runs it twice.

**Option B: managed settings.** The same key name, `enabledPlugins`, can be set by an administrator in managed settings. This enables the plugin across the organization, which fits when many repositories need it and not only ours.

**Option C: individual installs.** Developers install it for themselves, and the route varies by tool. VS Code extension users go through the **Manage plugins** dialog, while people running local sessions in the Claude desktop app follow the Desktop app steps for installing a plugin.

**Known gap.** Cloud sessions ignore plugins listed in a person's user settings. Someone who installed the plugin at user scope on a laptop should not assume it reviews the work done in a cloud session. Option A is described for local sessions only, and plugins distributed through managed settings have their own guidance, which we should read before promising cloud coverage.

**Decision.** Adopt Option A for this repository, add the install command to the onboarding checklist, and ask the administrators about Option B.